**Q: Do I have to copy trace IDs around and stitch Claude API spans onto my service's OpenTelemetry traces by hand? That's how I pictured it working.**

With the Anthropic SDK, the connection comes from nesting. Call the SDK from inside one of your own spans and you get three levels: your application span contains the SDK span, and the SDK span contains the API span.

In Go, calling from inside a span means starting it and passing its context on:

```go
ctx, span := otel.Tracer("my-service").Start(ctx, "summarize_issues")
defer span.End()
// ... pass this ctx to the SDK call ...
```

One Go-specific prerequisite applies. OpenTelemetry for Go registers no propagator by default, so call `otel.SetTextMapPropagator(propagation.TraceContext{})` during setup. Otherwise the SDK sends no `traceparent` header and the API span cannot join the trace.